**Asking an MCP server for its skills over JSON-RPC**

To enumerate the Agent Skills (folders of workflow instructions with a `SKILL.md`) on a Model Context Protocol server, a client expects a response whose `result` contains a required array called `skills`. The example in SEP-2640, the Skills Extension proposal of 2026-04-23 that is now a Final historical record, also shows `resultType` set to `"complete"`. With the entries elided, the reply looks like this:

```
{"jsonrpc": "2.0", "id": 4, "result": {"resultType": "complete", "skills": [...]}}
```

The message that produces it has empty `params` and names the method `skills/list`:

```json
{"jsonrpc": "2.0", "id": 4, "method": "skills/list", "params": {}}
```